Typing `@` in Claude Code opens a suggestion menu, and pressing Tab completes the path. The path that follows `@` may be relative or absolute. A message isn't restricted to one reference either: writing "@file1.js and @file2.js" points Claude at both files in a single prompt.